**I've been reading `updated_at` on Claude Academy enrollments as "last time this person studied." Is that accurate?**

No. On an Academy Enrollment from the List Academy Enrollments endpoint (`GET /v1/organizations/academy/enrollments`, Claude Enterprise organizations only), `updated_at` is an RFC 3339 timestamp that holds the latest of these events:

- when Claude Academy recorded the enrollment,
- the last change to `status` or `badge_issued_at`,
- when the member moved the enrollment to this organization.

Study activity isn't on that list unless it changes `status` or `badge_issued_at`. A recent value can also come from a member moving the enrollment to your organization, which says nothing about lessons. To see how far the member got, read `status.type` instead.